# Code review: reading the response of Remove User (Claude API, bash)

A teammate submitted a shell script that removes an organization member through the Claude API's Remove User endpoint, a beta organization endpoint, and logs the result with `jq`:

```bash
RESPONSE=$(curl -s https://api.anthropic.com/v1/organizations/users/$USER_ID \
    -X DELETE \
    -H 'anthropic-version: 2026-10-21' \
    -H "Authorization: Bearer $ANTHROPIC_API_KEY")
echo "Removed $(echo "$RESPONSE" | jq -r '.id')"
```

**The request is correct.** The endpoint expects one path parameter, the string `user_id`, which identifies the User to remove. `$USER_ID` sits at the end of the URL where that parameter belongs.

**The log line reads a deprecated field.** A 200 response carries `type`, `user_id` and `id`. The `id` field is deprecated in favor of `user_id`. Because `id` always has the same value as `user_id`, the output is accurate, and switching fields changes nothing in what gets printed. The script should still read `.user_id`.

**Nothing confirms that the removal happened.** The script prints "Removed" whatever came back. A success body looks like this:

```json
{
  "id": "user_01WxYzAbCdEfGhJkMnPqRsTu",
  "type": "user_deleted",
  "user_id": "user_01WxYzAbCdEfGhJkMnPqRsTu"
}
```

Here `type` names the kind of object that was deleted, and for Users its value is always `"user_deleted"`. That constant makes a convenient test.

**Suggested replacement for the last line:**

```bash
if [ "$(echo "$RESPONSE" | jq -r '.type')" = "user_deleted" ]; then
  echo "Removed $(echo "$RESPONSE" | jq -r '.user_id')"
else
  echo "Removal failed: $RESPONSE" >&2
fi
```